The `configs` object of an `mcp_toolset` maps tool names to configuration objects, giving per-tool overrides for a remote Model Context Protocol (MCP) server used through the Claude Messages API's beta MCP connector.

```json
{
  "type": "mcp_toolset",
  "mcp_server_name": "google-calendar-mcp",
  "configs": {
    "search_events": {"enabled": false}
  }
}
```

In this object, `search_events` is the key and `{"enabled": false}` is the value. Should the server have no tool by that name, the API still accepts the request, because the tools a server offers can change.